**Can we use Claude Fable 5 under the BAA in local Claude Code?**

Yes, if the organization is on a HIPAA-ready Claude Enterprise plan and has obtained Anthropic's HIPAA coverage for local Claude Code and Claude Cowork. With that coverage, members can use Covered Models under Anthropic's business associate agreement (BAA), and Anthropic names Claude Fable 5 as an example of a Covered Model. The coverage is for the two tools running on a member's own computer. It is available on request to organizations with an Anthropic account team, and it does not require zero data retention.